**Linked customers on the Overview tab**

**Linked customers** is the list on your OAuth app's **Overview** tab in the Claude Console. Each customer who has connected through Linked billing (Claude Platform OAuth, beta) appears there with a connection ID, which you can compare to the `connection_id` your back end stored at the code exchange. A second view of the same connection is on your User profiles page, where the customer's profile is marked **Linked**. That status is displayed only to members who have the Admin role.